# Briefing: Migration and Country Setup in the Arfiti Plugin

The Claude marketplace listing for the Arfiti plugin (claude.com/marketplace/plugins/arfiti) names migration from another system and country setup among the plugin's contents. They appear there beside the connector, a guide to operating its tools, the procedures of Arfiti's own agents, financial reports, budgets and cost allocation. Several components relate to those two areas.

**Finishing a migration.** The `/close-migration` command finalizes a migration of an ERP (enterprise resource planning system). It does three things: it runs final verification, presents a migration summary and advises on the next steps for going live with Arfiti.

**Reading balance documents.** The `balance-sheet-analyzer` agent accepts a balance sheet or a trial balance. Structured account lines are extracted from the document and mapped to the entity's chart of accounts, and the agent then identifies what additional data is needed.

**Researching a country's rules.** Two agents divide this work, and both rely on official sources.

- Payroll questions go to `payroll-specialist`: payroll taxes and contributions with their brackets and ceilings, the authorities that an employer pays, and statutory limits on per-diem and mileage.
- Other tax questions go to `tax-researcher`: indirect taxes (VAT/GST/sales tax), withholding tax on payments, tax authorities and jurisdictions, and filing forms and calendars.

**Building a country plugin.** Users who want their own country plugin can design one with `/author-country-plugin`. The plugin they design is either a payroll calculator or a VAT declaration, and it works with their Arfiti company through the same connector.